**Example: granting Anthropic access to `claude-key`**

A key named `claude-key` in key ring `claude-ring`, project `acme-prod` and location `us-central1` is about to become a customer-managed encryption key (CMEK) for Claude. Anthropic's service account needs the Encrypter/Decrypter role and the Viewer role on it. Use only the address shown here, not one received by chat or email. Each role takes its own gcloud CLI call to `gcloud kms keys add-iam-policy-binding`:

```bash
gcloud kms keys add-iam-policy-binding claude-key \
  --project=acme-prod --location=us-central1 --keyring=claude-ring \
  --member="serviceAccount:anthropic-cmek-client-us@gcp-anthropic-cmek-clients.iam.gserviceaccount.com" \
  --role=roles/cloudkms.cryptoKeyEncrypterDecrypter

gcloud kms keys add-iam-policy-binding claude-key \
  --project=acme-prod --location=us-central1 --keyring=claude-ring \
  --member="serviceAccount:anthropic-cmek-client-us@gcp-anthropic-cmek-clients.iam.gserviceaccount.com" \
  --role=roles/cloudkms.viewer
```